**Looking back and looking ahead: two rent roll skills compared**

Among the four skills in the Radix Underwriting plugin for Claude (create-deal-from-docs, expense-benchmark, occupancy-forecast and rent-roll-compare), the last two both analyze rent rolls for a Radix deal. A rent roll lists a property's units, leases and rents as of a given date. The two skills differ in input, direction and result.

| | rent-roll-compare | occupancy-forecast |
|---|---|---|
| Input | Two rent rolls for the same deal | The deal's latest rent roll |
| Time frame | Between two as-of dates | Forward 30/60/90 days |
| Result | A report of what changed | An occupancy view |

The report from rent-roll-compare covers several measures. These include occupancy, move-ins and move-outs, renewals versus new leases, lease trade-out (how the rent on a new lease compares with the rent on the one it replaced), rents versus market, and concessions. Both rent rolls have to describe the same Radix deal.

By contrast, occupancy-forecast projects forward, and it limits itself to changes that are already committed. A signed future lease counts as a scheduled move-in. A notice to vacate counts as a confirmed move-out. Prospective changes that have not been committed stay outside the view.

Move-ins and move-outs therefore appear in both skills with different meanings. In rent-roll-compare they are changes observed between two dates, while in occupancy-forecast they are commitments that will alter occupancy over the coming 90 days.